# Worked example: a tool-calling round trip with the OpenAI SDK and Claude

A developer has a weather assistant written for OpenAI Chat Completions and wants to try it with Claude through Anthropic's OpenAI SDK compatibility layer. The app defines one tool, `get_weather`, runs it when asked, and sends the result back.

**Declaring the tool.** The definition sits in `tools[n].function` with a `name`, a `description`, a `parameters` schema and `strict` set to true. The first three are fully supported. The layer ignores `strict`, so the tool arguments are not guaranteed to match the schema. Strict schema validation calls for structured outputs on the native Claude API. The same support applies to `functions[n]`, the field that OpenAI deprecated in favor of `tools`.

**Choosing when it runs.** The original app set `tool_choice` to `"required"`. Support for this field has limits: some models return a 400 error when a call is forced, whether by `"required"` or by naming a function. On such a model the developer changes the value to `"auto"`.

**Replaying the assistant turn.** The follow-up request includes the earlier assistant message. Its `tool_calls` field is fully supported, as are `function_call`, string content and `text` parts. Leftover `audio` and `refusal` fields, or content parts of type `refusal`, are ignored.

**Returning the result.** The weather data goes in a message with the role `tool`, as a string or as `text` parts, together with the fully supported `tool_call_id`. A `name` on that message is ignored. Code that uses the `function` role instead can send string content and has to include `name`, even though the layer disregards its value.